**Odd one: our computer use agent on Claude Opus 5.5 runs fine on Amazon Bedrock, but the same tool setup gets a 400 on the Claude API. Why the difference?**

You are probably sending the earlier computer use tool, `computer_20251124`. With Claude Opus 5.5 (`claude-opus-5-5`), whether it is accepted depends on the platform:

| Platform | `computer_20251124` on Claude Opus 5.5 |
|---|---|
| Claude API | 400 error |
| Claude Models on Google Cloud (Google managed) | 400 error |
| Amazon Bedrock | Keeps working |

On the Claude API and on Claude Models on Google Cloud (Google managed), computer use with this model requires the `computer_toolset_20260801` toolset. Switch your Claude API requests to that toolset. The Amazon Bedrock deployment can stay on `computer_20251124`.